A backend developer at a bike-rental company is rewriting a tool that sometimes needs a pickup time from the rider. Any of several server instances might receive the rider's answer, so she wants a template that does not wait in place.

Model Context Protocol (MCP) proposal SEP-2322, Multi Round-Trip Requests (created 2026-02-03, status Final), shows the new style of elicitation (a server asking the user for information) in Python-style pseudocode:

```python
def my_tool(request):
  if(request.requestState):
      state = decode(request.requestState)
  if(request.inputResponses):
      additionalInfo = decode(request.inputResponses)

  do_work(state, additionalInfo)
  if(more_info_needed):
    return IncompleteResponse();
  else
    do_more_work()
    return tool_result
```

The tool decodes `requestState`, the server's state returned through the client, if present, and `inputResponses`, the client's answers, if present. After `do_work(state, additionalInfo)`, it returns `IncompleteResponse()` when something is still missing, or finishes and returns the result. Servers must validate `requestState`. The current MCP specification overrides this historical record.